**The `memories` namespace in six SDK languages**

The `memories` namespace holds the calls for entries in a Claude Managed Agents memory store (beta). In Python, Ruby, TypeScript, Java, PHP and Rust it exposes `create()` for adding a memory, `update()` for modifying one and `retrieve()` for fetching one. Only the route to the namespace varies between these SDKs:

```text
Python, Ruby: client.beta.memory_stores.memories
TypeScript:   client.beta.memoryStores.memories
Java:         client.beta().memoryStores().memories()
PHP:          $client->beta->memoryStores->memories
Rust:         client.beta().memory_stores().memories()
```